A backend engineer at an events agency suspects that Claude's Zoom connectors will cover part of his project and that the rest will need code calling Zoom's API directly. He wants the two parts kept distinct in the plan so that his team knows what to build.

The `/setup-zoom-mcp` skill, from the partner-built Zoom plugin in Anthropic's knowledge-work-plugins repository, handles this with two conditional steps. If MCP is appropriate, the skill tells Claude to identify the likely Zoom MCP surface and the transport assumptions, meaning which Zoom MCP offering applies and how the connection is assumed to work. If MCP alone is not enough, Claude is told to define the REST API responsibilities separately. These are steps 2 and 3 of the workflow, following the step that classifies the goal as deterministic automation, AI tool orchestration, or a hybrid.